**Calling `/v1/messages/count_tokens` with curl**

`POST /v1/messages/count_tokens` is the Claude API's beta token counting endpoint. A curl call sends a JSON body with `messages` and `model`, and may add `system`, `thinking` and `tools`. The example below counts one user message for `claude-opus-5-5` with adaptive thinking, passing the API key as a bearer token:

```bash
curl https://api.anthropic.com/v1/messages/count_tokens \
    -H 'Content-Type: application/json' \
    -H 'anthropic-version: 2026-10-21' \
    -H "Authorization: Bearer $ANTHROPIC_API_KEY" \
    -d '{
          "messages": [{"content": "Hello, world", "role": "user"}],
          "model": "claude-opus-5-5",
          "thinking": {"type": "adaptive"}
        }'
```